**I expected a before-and-after list in the event for SSO group role mapping changes. Where do I find it?**

That activity doesn't have one. The Claude Compliance API type `org_sso_group_role_mappings_updated` records that the organization's SSO group role mappings were updated, but the mappings themselves are not included. It holds only the common fields: `type`, `actor`, `id`, `created_at`, `organization_id` and `organization_uuid`. You may be thinking of a different activity from `GET /v1/compliance/activities`, `org_sso_seat_tier_mappings_updated`, which can carry `previous_mappings` and `current_mappings` for identity provider group to seat tier mappings. The role mapping activity has no equivalent fields.